Freelance web developer Hana keeps two logins, one personal and one for a client. She kicked off a task on claude.ai/code yesterday, and today, trying to bring it into her terminal, she gets `Access denied`.

When Claude Code's `--teleport` flag reports `Access denied` or `Remote Control session expired`, there are two things to do. First, run `/login` locally to refresh the credentials, then reconnect:

```text
/login
```

```bash
claude --teleport
```

Second, confirm that the signed-in account is the same one that owns the cloud session. The token `--teleport` uses is short-lived and tied to a single account. In Hana's case the terminal was signed in to her personal account while the session belonged to the client login, so she signed in with the client account before reconnecting.